Priya builds a refusal message by gluing strings together in Bash, and one quoted file name breaks the JSON. Her script exits 0, Claude Code runs the very command she meant to deny, and a failure notice appears in the transcript.

The script is a Claude Code hook on `PreToolUse`, the event that fires before a tool call. If a hook prints JSON that can't be parsed or that fails schema validation, and exits with any code other than 2, including 0, the run is a non-blocking error. None of the fields are applied, so her denial had no effect. The action goes ahead unless the hook is one whose failure blocks the action, such as a hook with `onFailure` set to `"block"`.

The `<hook name> hook failed` notice carries the parse or validation message. Priya reads it to locate the broken quoting and fix her output.